A university librarian is moving course handouts into Zoom's document product. Her colleague in IT is scripting the move: send each file up, turn it into a new document, and check how the conversion is going.

Three Zoom Docs API endpoints match those tasks, and each has its own OAuth scope, meaning the permission string the app needs. The Zoom plugin for Claude in Anthropic's knowledge-work-plugins repository lists them in `granular-scopes.md`. Creating a file upload for docs import or attachments uses `docs:write:file_uploads` or `docs:write:file_uploads:admin`. Creating a new file by import uses `docs:write:import` or `docs:write:import:admin`. Getting file import status uses `docs:read:import` or `docs:read:import:admin`.

Uploading and importing are both write actions, yet their scope names differ, and the status check is a read. The script calls all three endpoints, so the colleague plans for a scope from each pair.